The owner of a fire-restoration company signs off on every estimate that leaves her office. Before her project managers start using an AI assistant for estimating, she wants to know what it can do to an estimate and who decides what gets changed.

The Verisk XactRestore plugin, which connects Claude to Verisk's XactRestore, lists four kinds of action. Claude can create rooms, add and adjust line items (the individual entries in an estimate), apply Quick Estimates, and surface pricing details. All four take place inside XactRestore workflows. On her second question, the plugin's Claude marketplace listing says that this happens "while keeping contractors in control of every change." That statement is the listing's own claim. In practice, a project manager describes the work that needs to be done, and Claude builds or refines the estimate through those four actions.